**What describes the package?**

Elif, a freelance web developer, is hand-writing a tool-call counter for Claude Code. She has a directory ready and wonders whether it needs a descriptive file, and whether that file needs a special flag to mark it as running code.

She is building a mod (Claude Code v2.1.287 or later). A mod is a plugin, and a mod needs a manifest, saved at `.claude-plugin/plugin.json` inside its directory. The manifest of the tutorial mod `first-mod` has no special fields, only `name`, `version`, `description` and `author`:

```json
{
  "name": "first-mod",
  "version": "0.1.0",
  "description": "Counts Claude's tool calls, shows the count beside the spinner, and adds a /tally command",
  "author": { "name": "Your Name" }
}
```

What makes the plugin a mod is in another file: the `modules` key in `hooks/hooks.json`.